**Q: My company gives us Claude Desktop through a third-party provider setup, and I'm forever spotting typos right after I hit send. Can I fix a message? I tried "Restart conversation from here" in Chat a while back and nothing happened.**

Both were addressed in Claude Desktop v1.46388.1 (2026-09-04) for third-party (3P) deployments. That release added an Edit button to your most recent message in Cowork and Chat sessions, so you can revise the message and resend it. The button applies to the latest message you sent.

The same release fixed the problem you ran into, where "Restart conversation from here" did nothing in Chat sessions.